A backend developer at a travel agency had an error handler that logged "forbidden" for every 403. When her job for listing Claude Tag Bundles failed, that single word told the on-call engineer nothing about which refusal had occurred.

The Claude API's beta List Bundles endpoint, `GET /v1/organizations/claude_tag/bundles`, has four method-specific errors, and all four use HTTP status 403:

- `api_key_scope_missing`
- `claude_tag_writes_not_enabled`
- `compliance_configuration_restricted`
- `organization_level_scoped_api_key_required`

Since they share a status, the status alone cannot tell them apart. Each code arrives as the value of `error.details.error_code` in the response body. She gave the handler a branch for each of the four codes so that alerts name the exact one. She also kept a default branch, because List Bundles, like any method, can return the general HTTP errors too.